Two IDs identify the session you want to stop in self-hosted Claude Managed Agents (beta): the work item's and the environment's. The Python SDK accepts them in different ways. The work ID comes first with no keyword, and the environment ID follows as `environment_id=`. After the call, print the returned object's state. The method is `client.beta.environments.work.stop()`:

```python
import os

import anthropic

client = anthropic.Anthropic()

work = client.beta.environments.work.stop(os.environ["ANTHROPIC_WORK_ID"], environment_id=os.environ["ANTHROPIC_ENVIRONMENT_ID"])
print(work.state)
```

Run this from operations tooling outside the worker host, with both environment variables set beforehand.